**Users can't change Claude Code's guard options from their own settings**

A developer who edits a user, project or local settings file, or launches Claude Code with `--settings`, cannot relax an organization's policy on mods through the built-in guard's options, and cannot switch those options on either. Mods are plugins that run code inside Claude Code, and the guard is the policy mod loaded ahead of the ones users install. Its `pluginConfigs` entry is disregarded everywhere except managed settings. This applies to both guard options, `allowManagedModsOnly` and `allowModsToOverrideDenyRules`.